A direct-mail company's agent reports that a postcard batch failed, but thousands of cards are printed the next morning. The batch ran as an MCP Task, a long MCP call in a Claude Managed Agents session with async tools (beta, header `managed-agents-2026-04-01`).

Anthropic's server checks a task's status until it ends, and sometimes it closes the call with an error result instead. That error describes the call, and the work might still complete on the MCP server. In these cases the MCP server gets no cancel request:

- the call reaches its time limit (up to 24 hours)
- the MCP server rejects a status check
- status checks keep failing

Before telling a customer that a mailing failed or sending it again, the company should confirm the batch's real state on its MCP server.